# Silence in Claude Tag: one thread versus a whole workspace

Claude Tag silence problems fall into two groups by how far they reach. Silence across a whole Slack workspace or channel usually comes down to the app's authorization or configuration. Silence in a single thread, while Claude answers everywhere else, isn't caused by a setting. In that case there are two possibilities: the thread is muted, or Claude's session for that thread is stuck.